**What simple compaction sends**

Under simple compaction, the request that follows the compaction holds two things: a summary of the conversation, written as one plain user message, and the new user turn. No earlier turns and no earlier thinking are replayed. It is the recommended client-side shape for Claude API models with preserved thinking, among them Claude Fable 5.2, Claude Mythos 5.2 and Claude Haiku 5.5, where replayed thinking blocks must match the conversation that produced them. A plain user summary carries no thinking, so nothing remains that could fail that check.